A food-truck scheduling app launches one container per agent job. Jobs that use saved location notes now fail as soon as they are picked up, and the worker logs `the work item carried no sessions token`. The developer had expected the agent to carry on without its notes.

Self-hosted Claude Managed Agents (beta) doesn't fall back that way. A work item is the queued job that a worker claims, and its per-session `secret` authenticates memory-store access. While memory support is enabled on `EnvironmentWorker`, a work item arriving without that `secret` fails if the session has memory stores attached.

`ant beta:worker poll --on-work` doesn't set `ANTHROPIC_WORK_SECRET` for the spawn script, so the script reads it from the work-item JSON on stdin:

```bash
ANTHROPIC_WORK_SECRET="$(jq -r '.secret // empty')"
export ANTHROPIC_WORK_SECRET
```

It then adds `-e ANTHROPIC_WORK_SECRET` to `docker run`. The same log line can also mean that self-hosted memory isn't enabled for the organization.